# How to report security posture results for one section

The Claude Compliance API groups an organization's security controls by a `section` field, but its security posture endpoint cannot filter. It takes no query parameters, and sending any returns 400. Fetch everything and group it in your own code.

**1. Send the request without a query string.**

```http
GET /v1/compliance/organizations/{organization_id}/security_posture
anthropic-version: <an available version>
x-api-key: <your key>
```

`anthropic-version` is required, and a missing or unavailable version returns 400; `x-api-key` is listed as optional. A 400 also results when the Compliance API is not enabled for the key's parent organization.

**2. Group by `section` (Python, on the parsed JSON).**

```python
from collections import Counter, defaultdict

by_section = defaultdict(Counter)
for control in posture["controls"]:
    by_section[control["section"]][control["rating"]] += 1

print(by_section["identity_access"])
```

The values are `capabilities`, `chats_desktop_mdm`, `claude_code_admin_console`, `claude_code_managed_settings`, `connectors_integrations`, `cowork_admin_console`, `cowork_desktop_mdm`, `data_privacy`, `healthy_adoption` and `identity_access`. New ones can be added, and this code gives an unknown one its own group, as it should.

**3. Interpret each `rating`.** The rating is a control's overall result and follows from its `status`. `passed` includes any automatic or manual control with an accepted risk in effect. `not_attested` marks a manual control (one only a person can check) without an attestation in effect. `descriptive` means unrated, which covers controls that do not apply or could not be read. Treat unrecognized ratings as not passed.

**4. Expect one mismatch.** A control rated `failed` may show as Passed on the Security posture page, because of an attestation that the endpoint does not return.